# Silent endings of a Linked billing connection

In Linked billing, a beta part of Claude Platform OAuth, a connection is the approved link that lets an app bill Claude API requests to a customer's organization. Several events end one without Anthropic emailing the customer.

Four of them originate with the app's developer. An Admin of the developer's organization can unlink the customer in the Console. The back end can reuse a refresh token after more than 30 seconds have passed since its first use. The developer can remove the approving test user from the **Test users** list. Or the developer can delete the app, which terminates every connection at the same moment.

A fifth case starts with the customer and is harmless to the link. When the customer approves the app again with other scopes, the earlier connection ends and a fresh one replaces it. The customer remains linked and gets no email about the change.

The start of a connection has quiet cases as well. The linking email goes out once the back end exchanges the code after approval. If the exchange never happens, or if an already linked customer approves once more, no message is sent.

Email is also best effort. Anthropic makes no promise that a message is sent or arrives, and certain organizations never get any. An app should therefore inform a customer directly each time it unlinks them, and should report a successful link in its own product.